Who made a call, and what kind of tool it targets, both decide whether it can be left running. If Claude's code made the call through programmatic tool calling, the application can't answer it with `status: "running"`. The same holds when the target is a server tool, a tool of the MCP connector, or the `wait` tool, which Claude uses to pause until a result arrives. These exclusions belong to async tools on the Claude Messages API (Claude Opus 4.8 and newer models), which cover only custom tools defined in the request.